**Q: I'm the Claude Owner and the Salesforce connector wants OAuth credentials I don't have. Where do they come from?**

They come from your Salesforce admin, who has two jobs before you can configure the Salesforce MCP connector for the Salesforce in Claude plugin. First, the admin follows Salesforce's setup guide to turn on the Salesforce MCP server. Second, the admin sends you the External Client App's consumer key and consumer secret.

Those two values are the credentials you enter in Claude under Organization settings > Connectors > "Salesforce (Beta)." Entering them takes Primary Owner or Owner access for the Claude organization. Salesforce in Claude is a beta on all paid Claude plans, open to organizations that Salesforce approves through its beta sign-up.